**Q: Our floor plan uses short names for machines and our data uses longer ones. Which spelling does claude-for-manufacturing keep in the layout?**

Both. In the machine rows of the floor layout in Anthropic's claude-for-manufacturing plugin, `Label` is copied verbatim from the drawing, with `?` appended when the read mark is `unsure`. `Asset` is the asset key, verbatim from the data, or `-` when the shape is unmapped. `Asset name` is the asset's own spelling in the data, so both spellings stay visible. The row's `Zone` must be one named in the `Zones` header line. The contract's worked example has such a case, with columns starting `Label`, `Asset`, `Asset name`, `Box`, `Zone`:

```
| Puma 3 | DOOSAN-PUMA-03 | Doosan Puma 3 | 0.07,0.64,0.16,0.22 | Cell C | clear | confirmed | 2026-11-10 |
```